**Everything we run is in the Default Workspace. Is that a problem for EFS?**

*Small team, we never made another workspace. The Compliance API is on, but enabling Enterprise Frontier Safeguards still gets refused.*

The workspace is the cause. Anthropic refuses to turn on Enterprise Frontier Safeguards (EFS) on the Default Workspace, and it likewise refuses to turn off Anthropic Human Review there. Having the Compliance API on satisfies a separate requirement and doesn't lift this restriction.

Make the change on a workspace other than the Default Workspace. Leave the Compliance API on when you do, since both changes are refused on any workspace while it's off.